**Q: Why do I have so many stopped sandboxes lying around after running openshell-policy from claude-quickstarts? Do they matter?**

Nothing in that reference deletes a finished session's OpenShell sandbox, because the sandbox's `/workspace` is how the session carries on later. Stopped sandboxes pile up as a result, and they matter because of a limit. The audit collector, which keeps the record of connections OpenShell allowed or denied, holds one stream open for each sandbox that exists, and the OpenShell gateway allows 1,024 on a connection. The README's advice is to delete old sandboxes on a schedule, using a filter of your own to choose them.